Suppose an argument proves ∫|P|² = H + 2Re(OD') exactly and later announces that it suffices to show ∫|P|² ≤ C·H. That final estimate is just the original conjecture plus a cosmetic shift. Circularity of this kind is detected by plugging the chain's own proven identities into the remaining gap, the point where "estimate X would finish it", and seeing whether the starting conjecture or something at least as strong comes back. The verifier patterns file of Anthropic's math-olympiad plugin labels this check Pattern 18, "Tautological reduction".